**Error code `-32602` in MCP**

When the parameters of a request fail validation under Model Context Protocol (MCP) version 2026-07-28, the response carries JSON-RPC error code `-32602`. That number tells the caller that the parameters supplied for the method are invalid or malformed. Invalid tool arguments are an exception, since MCP reports those as tool execution errors with `isError` set to true. The schema's name for the `-32602` error is `InvalidParamsError`.